**What became of Claude Code on the web**

A reader who remembers a feature named Claude Code on the web will now find it under a different name. After a period as a research preview, it moved to general availability, a change that Anthropic recorded in an entry in the Claude changelog. The entry gives the current name of the feature as Claude Code cloud sessions and lists Claude Code on the web as its former name.